# Troubleshooting unexpected List Memories results on Amazon Bedrock

This entry covers `GET /anthropic/v1/memory_stores/{memory_store_id}/memories`, the endpoint in the beta Claude API on Amazon Bedrock that lists the memories in a memory store.

**Every memory shows `"content": null`.** The request used the default `view`, which is `basic`. In that view you still see fields such as `id` (`mem_...`), `path`, `type`, `content_sha256`, `content_size_bytes`, `created_at`, `updated_at`, `memory_store_id` (`memstore_...`) and `memory_version_id` (`memver_...`), but the content is withheld. Add `view=full` to include it.

**You asked for `limit=100` and got 20 items.** See whether the request also has `view=full`. The `limit` parameter ranges from 1 to 100, yet the full view caps each page at 20 items. A request with no `limit` at all also returns up to 20, because 20 is the default. Rollup markers of type `memory_prefix` count toward the limit just as `memory` items do.

**Memories under `/notes-archive/` are missing from a `/notes/` query.** The `path_prefix` filter matches whole path segments. The prefix `/notes/` matches `/notes/todo.md` and does not match `/notes-archive/todo.md`. Trimming the value to `/notes` is not a fix, because the prefix must end with `/`. Send a separate request with `path_prefix=/notes-archive/`.

**The listing seems to end too early.** One response is one page. Read `next_page`, and if it is a string, pass it as the `page` query parameter on the following request. Continue until `next_page` comes back as `null`. To start again from the first page, omit `page`.